Putting everything in the system prompt can be tempting, but Anthropic recommends the first `User` turn for most prompt content on the Claude API, making an exception only for role prompting, which tells Claude who it is. The Python support chatbot example for Acme Insurance, which uses Claude Opus 5.6 (`claude-opus-5-6`), keeps the two kinds of text apart. Static context, sample interactions and guardrails are joined into `TASK_SPECIFIC_INSTRUCTIONS`. The description of the assistant Eva stays out of that join and serves as the system prompt, under the name `IDENTITY`.